Default-workspace spend limits on Claude Platform are monthly caps that may miss part of the usage in the default workspace, the workspace every organization has. The cap might neither count nor stop Claude Console usage such as playground, Claude Managed Agents sessions, or Claude Code and Claude Desktop usage by a member who signs in with a Claude Console account and uses the default workspace. All of that usage is covered by the organization's spend limit.